Concept-to-review time and rounds of revision tell a Marketing team how well Claude Cowork turns a campaign brief into an asset draft that follows brand guidelines. Cycle completion rate and manager time per review apply to HR, whose starting task is performance review drafting from rubric and manager notes. Time to first reviewable draft is the Product measure, for drafting PRDs (product requirements documents) from customer feedback and analytics. Anthropic proposes these pairings in its guide "Deploying Claude across your organization."